"Can you make me a quick check on fractions?" writes a math tutor who works with children of several ages. Nothing in her message shows which of them it is for. Under Anthropic's `k12-check-for-understanding` skill, Claude is to ask her for the grade.

The skill has Claude ask for the grade when it is not stated or inferable, and to ask before Step 2, the step that grounds the check in a standard. Its reasoning uses her exact topic: "fractions" spans several grades. The standard is what decides the number values, the representations and what is on-grade, so the answer changes the items themselves. Had the tutor written "fourth-grade fractions," or given details from which the grade could be inferred, the condition for asking would not be met.